Mei is mapping out the browser types for an internal reference sheet. She notices that cursor movement, script execution and key presses each have an input object, and she asks whether their settings are adjusted through one shared object or separately.

The Claude Messages API defines config override objects per action in the browser toolset. `BrowserHoverConfig` holds the overrides for `hover`, the action that moves the cursor without clicking. `BrowserJavaScriptExecConfig` does the same for `javascript_exec`, which runs JavaScript in the page context. `BrowserKeyConfig` belongs to `key`, which presses a key or chord. These are distinct from the input objects such as `BrowserKeyInput`, which describe a single call's arguments. On Mei's sheet, each of the three actions therefore gets its own config row, named after the action it overrides.